**Q: Once I set allowed workspace folders in Claude Desktop on 3P, shell commands in Code are locked to those folders on every OS, right?**

Not on every OS, and not fully on any. In Claude Desktop on 3P (third-party), setting `allowedWorkspaceFolders` turns on Claude Code's sandbox for Code shell commands on macOS, and on Linux and WSL2 where bubblewrap and socat work. Where that sandbox runs, most writes outside the list are refused, but most reads are not.

Elsewhere, Windows included, only Claude's file tools follow the list, and shell commands don't.

Check for competing policy too. Claude Code managed settings usually win over this key unless they set `parentSettingsBehavior: merge`, so a device with those settings may not behave as your folder list suggests.